Before fetching tags for a project, a caller already needs that project's ID, since the project tags endpoints of the Claude Admin API (a beta for eligible Claude Enterprise organizations) don't list projects. Once found by another route, the ID should be passed along as an opaque string. Get Project Tags receives it in the URL path through the parameter called `claude_project_id`.